**Routing slow, quick and unrecognized calls**

A programming course's grading helper lets Claude run slow test suites and list packages. The developer's handler blocks until tests end and raises an exception on any tool name it doesn't expect.

Async tools on the Claude Messages API, on models that support them, allow an immediate answer for each case. Anthropic's Python tutorial loop dispatches with `match call.name`. For `run_tests`, it starts the tests in the background and returns a result with `"status": "running"` right away. For `list_packages`, it returns a final result immediately, even while tests run. A `wait` call is answered after every new call has started. Any other name reaches the fallback:

```python
case _:
    first_results.append(
        {
            "type": "tool_result",
            "tool_use_id": call.id,
            "content": f"Unknown tool: {call.name}",
            "status": "failed",
        }
    )
```

A `run_tests` call without a string `package` input gets a `failed` result reading "Missing input: package".